An outdated API key left in the environment can break Claude API authentication for someone who intends to use a token. With both credentials present, the key takes precedence (some older Claude SDK majors send both headers), and the stale key brings a 401 `authentication_error` regardless of the token's validity. The two variables involved are `ANTHROPIC_API_KEY` and `ANTHROPIC_AUTH_TOKEN`. Keep the intended one and unset the other; for example, someone relying on a working key clears the token:

```bash
unset ANTHROPIC_AUTH_TOKEN
```